An IT administrator at a school is wiring up automatic notices in Zoom chat. Every request fails, and she is no longer sure whether her app is supposed to act as a person or as a bot.

That question is the first check in the Team Chat preflight runbook of the partner-built Zoom plugin, in the anthropics/knowledge-work-plugins repository. There are two integration types, and each pairs an authentication method with its own endpoints:

- User type (Team Chat API): user OAuth with `/v2/chat/users/...`
- Bot type (Chatbot API): client credentials with `/v2/im/chat/messages`

The runbook puts this first for a stated reason: "If this is wrong, everything else will fail." She compares how her app gets its token with the endpoint it calls, and makes sure that both belong to the same type before checking anything else.